**Scheduled presets in business-pulse**

The business-pulse skill in Anthropic's small-business plugin is schedulable, and the chosen preset decides the shape of its one-page business snapshot, known as the pulse. There are two presets. Monday runs at the start of the week and gives a full, forward-looking pulse covering what's coming and what needs attention. Friday runs at the end of the week and gives a recap of what moved, what closed and what slipped.